**What's the difference between Escape and Shift+Return in Claude Design?**

*I'm working in a group nested inside an artboard, and both keys seem to go "out." Which one should I use when?*

They travel different distances. In Claude Slides and Claude Design, Escape finishes editing text, and then it takes you back out to the slide in a deck, or out of the artboard in a design. Shift+Return goes up one level at a time. Since a group has its own objects inside it and layers sit inside an artboard, Shift+Return suits climbing step by step through that nesting, and Escape suits ending a text edit or leaving the artboard. On Windows keyboards, Return is the key labeled Enter.